Regex and BM25, the two variants of the tool search tool on Claude Platform, share the same model requirement: Claude 4.5 or later. Choosing `tool_search_tool_regex_20251119` (Claude searches with regex patterns) over `tool_search_tool_bm25_20251119` (Claude searches in natural language) therefore doesn't change which models qualify. Supported model IDs include `claude-opus-5-6`, `claude-sonnet-5-6`, `claude-haiku-5-5`, and `claude-opus-4-5-20251101`.